**Question:** I'm trying to benchmark my Claude agent's speed, but my database calls and office Wi-Fi keep muddying the numbers. How do people separate out the model's share?

**Answer:** Remove the variables you aren't testing. The Claude Cookbook's latency eval for the Claude API uses simulated tools in place of real backends and gives every call the same fixed network time, so the timings isolate the model. It also runs all 154 tasks three times to reduce nondeterministic variance.

Keep the limit of this method in mind. Your real backend services and network will add latency of their own, and these timings leave it out. They are useful for comparing model configurations against each other, but they don't include everything your users will wait for in production.